A publishing house is retiring its old royalties API, and Amara, the admin, wants Claude to stop calling it today, including in threads that editors already have open.

The access comes from a Claude Tag authorization server connection, which obtains access tokens from the publisher's OAuth 2.0 server. On the **Federated agent access** page, Amara finds the server in the **Authorization servers** table, clicks **Remove** in its row, then **Remove server** in the confirmation. Claude stops using the connection within about a minute, in existing threads as well as new ones, and the connection is removed from its access bundle.

One thing outlasts the removal: an access token the server already issued stays valid with that server until it expires. Agent Proxy, which held the token for Claude's requests, discards its copy along with the connection.